# Decision Guide: Picking a Custom UI Approach for the Zoom Meeting SDK on Windows

According to the Meeting SDK (Windows) skill in the Zoom plugin of the anthropics/knowledge-work-plugins repository, a custom meeting UI can be SDK-rendered (the SDK draws the video), self-rendered (the app draws raw frames), or a hybrid of both. Three questions narrow the choice.

**Is this a standard meeting app that never touches pixels?** SDK-rendered is the skill's recommendation, particularly when development speed and less code matter. Rendering effort is minimal, CPU use and code complexity are low, and implementation takes hours. Rule it out if you need raw frames, custom filters or effects, your own graphics engine, more than one rendering surface per container, or pop-out windows, which are impossible because elements are regions inside one container.

**Is the video itself the thing being processed?** The skill lists self-rendered, built on `IZoomSDKRenderer` plus raw data, as best for custom rendering engines, video processing and effects, multi-window layouts, recording with overlays, streaming applications, and research or computer vision. Effort and complexity are high, CPU use is higher unless GPU-accelerated, and the work takes days.

**Are raw frames needed only for some participants?** Hybrid fits. The main meeting window stays SDK-rendered while raw frames serve a recording with watermarks, one participant popped out into a custom-rendered window, or computer vision on one feed while others display normally. Pixel access and effects cover the selected users. The skill rates hybrid medium on effort, CPU and complexity, and estimates hours plus targeted raw data work.